# Questions and answers about Sumsub for Claude

**Where does the integration appear, and how is it described?**
It is listed in the Claude marketplace on claude.com. The tagline beneath the Sumsub name reads "Verify identities, businesses, and prevent fraud."

**What does it connect to?**
It connects to the user's Sumsub account, which is how compliance operations are brought into Claude.

**Which tasks does the listing say can be done outside the Sumsub Dashboard?**
Four are named. By the listing's account, users can draft regulatory reports, investigate suspicious activity, put together due-diligence dossiers, and sort their review queue by risk, all without clicking through the Dashboard.

**How many tools does it offer?**
Eighteen are listed. In the listing's order, they are:

```
how_to_sumsub
verification_level_list
verification_level_get
questionnaire_list
questionnaire_get
vasp_list
applicant_status_get
applicant_list
applicant_get
applicant_timeline_get
transaction_get
transaction_list
applicant_aml_case_get
applicant_fraud_network_list
applicant_create_individual
applicant_create_company
verification_link_create
feedback
```

**Is there one tool for each of those four tasks?**
No name among the 18 mentions triage, dossiers, investigations or reports. Most names refer instead to objects such as applicants, transactions, questionnaires, verification levels and verification links. The letters `aml` in `applicant_aml_case_get` stand for anti-money laundering.

**Which names open and close the list?**
The first is `how_to_sumsub` and the last is `feedback`.